**How to annotate a document with the view-pdf skill**

The view-pdf skill in the pdf-viewer plugin (Anthropic's anthropics/knowledge-work-plugins repository) lays out a collaborative annotation workflow in which Claude proposes markup and the user approves it. The skill gives Claude these steps.

1. Open the document with `display_pdf`, which returns a `viewUUID` identifying the viewer.
2. Read the relevant page range with the `get_text` action of `interact`. The action handles at most 20 pages, and it exists to inform annotation choices rather than to produce summaries.
3. Describe to the user the batch of annotations that Claude intends to make.
4. After approval, apply the batch with `add_annotations` and capture the result with `get_screenshot`, which turns a page into an image for verification.
5. Show the user, ask for edits and iterate.
6. When the work is done, remind the user that the annotated PDF can be downloaded from the viewer toolbar.

Step 4 fits in one call. `interact` takes the `viewUUID` plus one or more commands, and the skill asks Claude to batch several through the `commands` array, where they run sequentially. Each batch should close with `get_screenshot` so that changes are verified visually.

Revisions in step 5 can draw on the other annotation actions. `update_annotations` changes an existing annotation and needs both its id and its type, while `remove_annotations` deletes by an array of ids. For marking words on the page, the skill favors `highlight_text` over manually specified rects, since it locates the text from a query and highlights it.